**Inviting in waves**

Inviting in waves is the rollout approach for a Claude Team or Enterprise organization that has fewer seats than staff. The first invitations go to the teams whose answers in the staff check-in (the three questions sent to staff while the AI use policy was being drafted) showed the most AI use. Everyone else is told when their turn will come. The AI use policy itself isn't phased: it applies organization-wide from day one.